A stripped-down prompt passes case 41 of an eval while the carefully tuned Claude API prompt, plainly the stronger of the two, fails it. Before concluding that the weak prompt has a hidden strength, a developer should inspect the case and the grader, because a bug in one of them explains such a result far more often than a true reversal does. In Claude Platform's eval health checklist, case 41 is an inverted item, and finding such items works as a smoke test.